**Bundle plugin pipelines aren't open to every organization**

Bundle plugins, managed through the beta Claude Tag API for Claude Enterprise organizations, let a pipeline give a team a plugin. The pipeline updates the plugin list of a Claude Tag Bundle, which gives Claude tools in the Slack channels and workspaces it's attached to. That plan assumes additions are allowed, and for some organizations they aren't. Organizations with restricted changes, including ones that store data outside the US, can be unable to add plugins, so account for this limit at the planning stage.